**`/zra/crm/settings` (Zoom Revenue Accelerator API)**

`/zra/crm/settings` is the path on which the Zoom Revenue Accelerator API manages a CRM API connection. It takes three methods. POST registers the connection and has the operation ID `registerCrm`. GET returns the current CRM API registration under `getCrmRegistration`. DELETE unregisters the connection under `unregisterCrm`. These three operations belong to the CRM tag in the endpoint inventory that the partner-built Zoom plugin keeps in anthropics/knowledge-work-plugins.